A developer maintaining an offboarding tool for a game studio works from a list of service accounts, each followed by the workspaces it should leave. She already knows a call organized the other way around, starting from the workspace, and wonders whether she must restructure her loop.

She does not have to. The Claude API's beta organization API offers the removal from both directions. The workspace-side form is:

```
DELETE /workspaces/{workspace_id}/service_accounts/{service_account_id}
```

Its mirror, Remove Workspace From Service Account, is addressed from the service-account side:

```
DELETE /v1/organizations/service_accounts/{service_account_id}/workspaces/{workspace_id}
```

Because her data starts with the service account, the second path matches her loop directly. It removes the service account from the named workspace and needs an OAuth access token with the `org:admin` scope; an Admin API key is not accepted.